**Who can change a Claude Approvals policy file**

A Claude Approvals policy defines who has to approve a GitHub pull request, and it's stored as a file in your repository, such as `.claude/approvals.yml`. Because it's a repository file, your GitHub permissions decide who can change it. Anyone who can merge into the default branch can change a policy file, and the default branch is where Claude Approvals takes the policy files that it applies.